**Q: I'm on Max in the US and granted all the Health permissions, yet Claude for iOS still can't give me trends for a couple of metrics. What else could cause that?**

With plan, location, and permissions covered, look at the data itself. Claude for iOS reads from Apple Health, so ensure that the metric is actually being recorded. Some data types require an Apple Watch or a compatible device. History is the other possibility: if you recently started tracking a metric, there may not be enough historical data for trend analysis. A request like "Show me how my resting heart rate has changed over the past three months" depends on readings from that period. Health features are in beta for Pro, Max, and Ultra plans and limited to US users.